**Q: What should the span hierarchy look like when my request handler calls Claude, and what do I do to get it?**

Expect three levels. Your application's span is outermost, it contains the span from the Anthropic SDK, and the SDK span contains the Claude API span. You get that nesting in OpenTelemetry by making the SDK call from inside one of your own spans.

With the Anthropic Go SDK, start a span and hand its context to the call:

```go
ctx, span := otel.Tracer("my-service").Start(ctx, "handle_request")
defer span.End()

message, err := client.Messages.New(ctx, params)
```

Go also needs `otel.SetTextMapPropagator(propagation.TraceContext{})` during setup. No propagator is registered by default, and without one the API span cannot join the trace.